**Argo CD owns the Claude Enterprise MCP tunnel install we're retiring. What changes compared with the plain Helm removal?**

Follow the Helm steps with these differences. First, turn off automated sync. Then stop the pods without `helm uninstall` or the `&&` before it:

```bash
kubectl -n mcp-tunnel scale deployment/mcp-tunnel --replicas=0
kubectl -n mcp-tunnel wait --for=delete pod --timeout=330s \
  -l app.kubernetes.io/instance=mcp-tunnel,app.kubernetes.io/component=gateway
```

When the pods are gone, delete this install's Application. At the cleanup check after deleting credentials, renewal pods may stay on Argo CD, and they are the one allowed exception to an empty list. If an object stays, remove its `argocd.argoproj.io/hook-finalizer` finalizer, for example with `kubectl edit`. Substitute the install's own name if it isn't `mcp-tunnel`.